Yuki's support bot resends a growing conversation on every call. To reuse the repeated part, she wrote a helper that walks the request backward, finds the final eligible block and attaches a prompt-cache marker to it. The helper breaks whenever a new block type appears.

The beta Messages API (`POST /v1/messages`) can place the marker for her. It has a top-level `cache_control` body parameter, set beside `model`, `max_tokens` and `messages` instead of inside a content block. When it is present, the API automatically applies a `cache_control` marker to the last cacheable block in the request.

The parameter is optional and takes a `BetaCacheControlEphemeral` object or `null`. Yuki deletes her helper, sets `cache_control` once at the top level of each request, and lets the server find the last cacheable block.